An operations manager wants a table of every bulk move of design work, with a column that says whether it covered reusable layouts, shared style libraries or ordinary projects. His draft shows an empty cell for the earliest moves, and he has labelled them "nothing moved".

That label misreads the data. In the Compliance API feed (`GET /v1/compliance/activities`), `design_systems_migration_started` records a member starting a migration run that publishes Claude Design projects as claude.ai artifacts. Its optional `project_types` array lists the types the migration covers: any of "design_system", "template" and "project".

The array is empty on activities recorded before the field existed, so "not recorded" is the accurate label for those rows. To see what such a run published, he can look up the `design_project_artifact_published` activities that carry the same `design_systems_migration_id`.